In a marketing platform, a manager approves each outgoing action from a queue. One approval, clicked hours late, returned success, yet nothing was published. A late lookup result elsewhere failed with a 400.

Both calls had gone void. The platform uses dynamic workflows in Claude Managed Agents (beta), where a workflow run does its work on threads. Once the run finishes with a thread, or the run ends, any tool call from that thread still waiting on your client is void. The server records no result for it and can reject a tool result sent afterward with a 400.

Confirmations fail more quietly: a tool confirmation that arrives too late gets a 200, and that status doesn't show the tool ran. The queue should not label an action "done" on a 200, and it should drop a run's pending items at `workflow_run.status_ended`. After an interrupt, a call might still be waiting, so answer it.